**Q: Our error handler treats every 401 from the Claude API as "bad credential" and alerts someone to replace the key. Is that assumption safe?**

Not always, so read the message too. A 401 `authentication_error` whose message begins with `CORS requests are not allowed for this Organization` comes back even though the credential is valid. It means that an organization or workspace setting blocked a browser request. Settings that do this include legacy zero data retention (Legacy ZDR) and HIPAA readiness.

Replacing the key won't help in that case, and no Claude Console setting overrides the block. The block applies only to requests that include an `Origin` header, which browsers add, so the fix is to have your back end create a new request to the Claude API.